**Q: Any Sonnet or Haiku option for per-message effort on Amazon Bedrock? I mean the regular listing, not `bedrock-runtime`.**

None. Amazon Bedrock has the shortest list of any platform for per-message effort, the beta feature that lets a system message set a new effort level for later turns. Its Messages API supports Claude Fable 5.1, Claude Mythos 5.1 and Claude Opus 5.5, with `mid-conversation-output-config-2026-07-01` required.

Other AWS routes fill the gap. Claude Sonnet 5.6 is listed on Amazon Bedrock (`bedrock-runtime`), where the beta value goes in the request body's `anthropic_beta` array. Claude Platform on AWS lists Claude Sonnet 5.6, Sonnet 5.5 and Haiku 5.5. On Amazon Bedrock, unsupported models, and Claude Opus 5, answer an effort change with the 400 error `Extra inputs are not permitted`.